Some `/workspace` volumes are at risk when self-hosted Claude Managed Agents on Kubernetes is upgraded from 0.16.0 or earlier. The upgrade can permanently delete the volumes belonging to sessions that were deleted or that were lost in a restore. To keep the files, copy them out with your own Kubernetes tools, and do so while the old release is still running.